**Migration note: from a permissive toolset to server evaluation (Python SDK)**

A team running a Claude Managed Agents (beta) agent starts from this `tools` value, passed at agent creation. Every tool in the agent toolset runs unchecked except `bash`, which needs confirmation before each command:

```python
tools = [
    {
        "type": "agent_toolset_20260401",
        "default_config": {"permission_policy": {"type": "always_allow"}},
        "configs": [
            {"name": "bash", "permission_policy": {"type": "always_ask"}},
        ],
    },
]
```

Here `default_config.permission_policy` is the toolset-wide rule, and each `configs` entry replaces that rule for the one tool it names.

The team now wants the server to evaluate calls before they run, including calls to a GitHub MCP server. That takes an explicit `{"type": "auto"}`, because in the API no toolset defaults to `auto`. (Amazon Bedrock differs: a toolset sent without a policy gets `auto`, or `always_ask` where `auto` isn't available.) The value is accepted in a toolset's `default_config`, in a `configs` entry, or in a custom tool's definition.

```python
agent = client.beta.agents.create(
    name="Ops Agent",
    model="claude-opus-5-6",
    mcp_servers=[
        {"type": "url", "name": "github", "url": "https://mcp.example.com/github"},
    ],
    tools=[
        {
            "type": "agent_toolset_20260401",
            "default_config": {"permission_policy": {"type": "auto"}},
            "configs": [
                {"name": "bash", "permission_policy": {"type": "always_ask"}},
            ],
        },
        {
            "type": "mcp_toolset",
            "mcp_server_name": "github",
            "default_config": {"permission_policy": {"type": "auto"}},
        },
    ],
)
```

Both toolsets now default to `auto`, and the `bash` override survives the migration on purpose. When the server allows a call under `auto`, nobody reviews it, and what it does might not be reversible. The team wants a person to see shell commands first, and `always_ask` is the policy that provides that review. MCP toolsets take the same kind of `configs` override, keyed by the tool name that the MCP server reports.